# Decision Guide: Can This Zoom Meeting SDK Web App Be Isolated?

Gallery view complaints and performance complaints about Zoom Meeting SDK Web apps often share a cause. The partner-built Zoom plugin for Claude, found in the anthropics/knowledge-work-plugins GitHub repository, attributes many of them to missing cross-origin isolation in its reference "Web: SharedArrayBuffer and Gallery View". The branches below apply that reference's guidance.

**What does the console show?**
Evaluate `window.crossOriginIsolated` in the browser's DevTools console. The reference's debug checklist says that it should be `true` for features that depend on SharedArrayBuffer, abbreviated SAB. A result of `true` satisfies that item. Any other result means that the page is not cross-origin isolated, and the next questions apply.

**Is the app placed in a context that breaks isolation?**
Some iframes and some proxies do break it, according to the reference. Where the developer can choose how the app is embedded, the advice is to keep it out of those contexts.

**Is isolation impossible in this environment?**
The reference recognizes that some environments cannot be isolated, and it offers an enterprise proxy and incompatible embeds as examples. In that case gallery view and HD features should be treated as best-effort, and the app should fall back gracefully.

| Situation | Guidance from the Zoom plugin's reference |
|---|---|
| `window.crossOriginIsolated` is `true` | This is the expected value for SAB-dependent features. |
| An avoidable iframe or proxy breaks isolation | Avoid embedding the app in that context. |
| The environment cannot be isolated | Treat gallery view and HD features as best-effort and fall back gracefully. |